**Windows default for Accept connections from all network interfaces**

**Accept connections from all network interfaces**, a setting of the Claude Code JetBrains plugin, is on by default on Windows. The port of the plugin's `ide` MCP server is therefore reachable from your local network, and session traffic and the auth token travel in cleartext when Claude Code connects over the network. Turn the setting off and restart the IDE unless Claude Code can't reach the IDE over loopback, as with WSL2's default NAT networking. On WSL2, switch to mirrored networking (Windows 11 22H2 or later) before turning it off.